The Files API is how you download files that Claude generates with the Claude API's code execution tool. In the Python SDK, `client.files.retrieve_metadata` supplies the filename, `client.files.download` fetches the content, and `write_to_file` saves it. Here `file_id` is an ID taken from the code execution tool result:

```python
client = Anthropic()

file_metadata = client.files.retrieve_metadata(file_id)
file_content = client.files.download(file_id)
file_content.write_to_file(file_metadata.filename)
```